Ctrl+C behaves differently at the idle prompt of an attached background session as of Claude Code 2.1.295. It now leaves a pending `/loop` wakeup alone. As a result, pressing Ctrl+C twice detaches from the session and the loop keeps running. Stopping the loop takes a different key, which is Esc.